A moving company's quote builder collects every pending action in a list, waits for the agent to go quiet, and then works through the list. The bookkeeping for that queue has become the longest part of the Java class.

A Claude Managed Agents stream loop can do without the queue. Each paused tool call is answered when its own tool-use event arrives, with the call's ID already in hand. The idle branch sends nothing. If the session goes idle with stop reason `requires_action`, it is waiting on the client, and the loop keeps streaming.

```java
var ask = Optional.of(BetaManagedAgentsAgentEvaluatedPermission.ASK);
for (var event : stream) { // needs Java SDK 3.3.0+
    if (event.isAgentToolUse()) {
        var call = event.asAgentToolUse();
        if (call.evaluatedPermission().equals(ask)) confirm.accept(call.id(), approve(event));
    } else if (event.isSessionStatusIdle()) {
        if (!event.asSessionStatusIdle().stopReason().isRequiresAction()) break;
    }
}
```

`confirm` (sends the allow or deny) and `approve` (decides, denying when unattended) are developer-written. MCP tool calls get the same treatment under `isAgentMcpToolUse()`.